Knowing when authentication has finished, so the app can proceed to a meeting, requires a listener in the Zoom Meeting SDK for Windows. The `zoom-meeting-sdk-windows` skill in the partner-built Zoom plugin gives the listener a completion callback that joins the meeting:

```cpp
void OnAuthenticationComplete() {
    std::cout << "Authentication successful!" << std::endl;
    JoinMeeting();  // Proceed to join meeting
}
```

That callback runs when the `AuthResult` is `AUTHRET_SUCCESS`. The result arrives in `onAuthenticationReturn(AuthResult ret)`, on a class that derives from `IAuthServiceEvent`.